`hooks/scripts/validate-commit.sh` is a bash hook script in `code-quality`, the standard example plugin in the plugin-structure skill of Anthropic's plugin-dev plugin (GitHub repository anthropics/claude-plugins-official). Its header comment states its job: "Validate code quality before task completion". The plugin's `hooks/hooks.json` registers the script as a command under the `Stop` hook and locates it through `${CLAUDE_PLUGIN_ROOT}`, the variable Claude Code plugins use for portable path references. The `Stop` entry reads:

```json
"Stop": [
  {
    "matcher": ".*",
    "hooks": [
      {
        "type": "command",
        "command": "bash ${CLAUDE_PLUGIN_ROOT}/hooks/scripts/validate-commit.sh",
        "timeout": 45
      }
    ]
  }
]
```